**Can every organization delete an EFS storage destination?**

*I assumed that any admin could delete Anthropic's record of our S3 bucket once we detached it. We run on Claude Platform on AWS. Am I wrong?*

Yes. For Enterprise Frontier Safeguards (EFS, in beta), the right to delete a storage destination depends on the platform:

- **Claude Platform on AWS:** once a workspace has used the storage destination, you can't delete it.
- **Claude Platform:** a destination for an Amazon S3 bucket can be deleted only if Anthropic's records show that your organization uses Claude for internal tools alone.

Since a workspace used your bucket on Claude Platform on AWS, the delete isn't available to you. Leave the bucket's IAM roles in place and talk to your Anthropic account team before you remove Anthropic's access.